**Poll for Work on Claude Platform on AWS**

On Claude Platform on AWS, the beta Poll for Work endpoint, which long polls a self-hosted sandbox environment's work queue, is called with SigV4 signing and an `anthropic-workspace-id` header:

```bash
curl https://aws-external-anthropic.$AWS_REGION.api.aws/v1/environments/$ENVIRONMENT_ID/work/poll \
    -H 'anthropic-version: 2026-10-21' \
    -H 'anthropic-beta: managed-agents-2026-04-01' \
    --aws-sigv4 "aws:amz:$AWS_REGION:aws-external-anthropic" \
    --user "$AWS_ACCESS_KEY_ID:$AWS_SECRET_ACCESS_KEY" \
    -H "x-amz-security-token: $AWS_SESSION_TOKEN" \
    -H "anthropic-workspace-id: $ANTHROPIC_AWS_WORKSPACE_ID"
```

The AWS region appears in both the host name and the signing string. Direct calls are not needed, as the pre-built environment worker in the SDKs and CLI invokes the endpoint automatically.